**Is one API call enough to run a managed agent?**

*I expected to post a prompt to Claude Managed Agents and get an answer back in a single call. Is that how it works?*

No. A first run on Claude Managed Agents (beta) has four steps, shown here with the Python SDK's method names:

1. Create an agent, which defines the model, system prompt and tools, with `client.beta.agents.create`.
2. Create an environment, the sandbox where the agent runs, with `client.beta.environments.create`.
3. Start a session, a running instance of the agent in that environment, with `client.beta.sessions.create`, referencing both objects.
4. Open an event stream, send a user event with the task, and process events as they arrive.

The prompt only enters at step four, and the answer comes back as streamed events.